**Q: I assumed the WorkOS connector only lets Claude look things up and can't change anything. Is that right?**

No, it can take action as well as query. Through the WorkOS connector, Claude can create and update organizations, manage users and memberships, configure connections, and run other administrative operations in your WorkOS workspace. There is a safeguard on the riskier changes: destructive and billing-sensitive actions require explicit confirmation before they run. Read-only is available as a setting, since admins can restrict the connector to read-only or disable it. Even when changes are allowed, the connector's access is always scoped to what your WorkOS role is allowed to do.